Server tools in the Claude API, including `web_search`, `code_execution` and `mcp_toolset`, do not accept `eager_input_streaming`. The field, which turns off buffering of tool input on a stream, is not valid on them. It belongs only on user-defined tools, meaning the tools that a developer defines with a name, a description and an input schema. Even when a request is streamed, server tool definitions should be left without the field.